On an `idle` Claude Managed Agents session, `user.interrupt` usually does nothing, but it has one recovery use. A session on a self-hosted environment can end up `idle` with `stop_reason: requires_action` and no error event when its worker failed the work item it had claimed, for instance because of a memory-store mount error. Sending the interrupt in that state re-queues the work so that the next worker claim picks it up.